Managing contacts, campaigns, automations and deals from inside Claude, and getting AI-powered marketing insights in the same place, is what one plugin in the Claude marketplace describes as its purpose. Its listing names three areas: marketing automation, email marketing and customer relationship management (CRM). These functions are powered by ActiveCampaign, and the plugin is listed under the name ActiveCampaign.